A library is automating data checks in a catalog program with long record lists. Claude asks to move down the list, the handler runs the request, and the next screenshot looks identical to the one before.

Claude's computer use tool, which controls a desktop through screenshots, mouse and keyboard, includes a scroll action. That action takes a direction (up, down, left or right) and a specified amount. Scrolling reliability is a listed limitation, though, since in some applications the scroll doesn't take effect.

Keyboard alternatives can help in those programs, and Page Down is one example. The library's developer can add a line to the prompt saying that if the catalog list doesn't move after scrolling, Claude should press Page Down. In the `computer_toolset_20260801` toolset, the `key` member accepts an optional `repeat` count from 1 to 100, which the handler should honor.